# Design note: a Python preflight check for Claude API parameters

Several 400 validation errors from the Claude API depend only on values the client already holds. A small Python function can catch them before a request is sent.

```python
def preflight(body: dict, api_version: str, model_max_tokens: int) -> list[str]:
    problems = []
    if body["max_tokens"] > model_max_tokens:
        problems.append("max_tokens is above the model's limit")

    if api_version == "2026-10-21":
        for name in ("temperature", "top_p", "top_k"):
            if name in body:
                problems.append(f"remove {name}")
    elif api_version == "2023-06-01" and "temperature" in body:
        if not 0.0 <= body["temperature"] <= 1.0:
            problems.append("temperature must be 0.0-1.0")

    budget = body.get("thinking", {}).get("budget_tokens")
    if budget is not None and budget >= body["max_tokens"]:
        problems.append("budget_tokens must be below max_tokens")
    return problems
```

**Output cap.** The API returns a 400 when `max_tokens` exceeds the model's limit. The caller supplies that limit for the model in use.

**Sampling parameters.** The function branches on API version because the rules differ in kind. Version `2023-06-01` checks that `temperature` falls within 0.0 to 1.0. Version `2026-10-21` refuses `temperature`, `top_p` and `top_k` outright, for all models.

**Thinking budget.** In extended thinking, `budget_tokens` sets the budget for the model's thinking. The comparison uses `>=` because a budget equal to `max_tokens` is rejected just like a larger one.

**Known gaps.** An invalid schema in a tool definition is also a 400, and this function does not examine tools. Model-specific rules are absent as well. Claude Opus 5.6, Claude Sonnet 5.6, Claude Opus 5.5, Claude Opus 5, Fable 5/5.1/5.2, Opus 4.8 and Opus 4.7 reject `thinking: {type: "enabled", budget_tokens: N}` and the three sampling parameters, though Claude Sonnet 5.6 can accept a default sampling value before version `2026-10-21`.